**Ruby: `is_a?(Anthropic::MessageParam)` filters out everything**

*My filter returns an empty list since the Claude SDK upgrade, and `message[:role]` gives `nil`. Did the messages lose their roles?*

The roles are intact. In Ruby SDK v2 (Claude API version `2026-10-21`), `Anthropic::MessageParam` is a union of three role classes, so `message.is_a?(Anthropic::MessageParam)` is `false`. Matching still succeeds in a `when Anthropic::MessageParam` branch and with `grep`. Separately, an instance made with `.new` omits `:role` from `to_h`, which goes with `message[:role]` being `nil`. Read `message.role` instead.

```ruby
# Before
typed = messages.select { _1.is_a?(Anthropic::MessageParam) }
roles = typed.map { _1[:role] }

# After
typed = messages.grep(Anthropic::MessageParam)
roles = typed.map(&:role)
```